All Claude API traffic at a job board goes through one helper function that sends a request and waits for the reply. It serves the résumé assistant that candidates type into, the nightly categorizing of new listings, and the weekly digest for recruiters. Finance wants lower spend without worse output.

One question sorts this traffic: is anyone waiting on the response? Every request that no one is waiting on belongs on the Batch API, which takes 50% off every token, cached ones included, and returns results at any time within 24 hours. The interactive path is kept for the rest.

Listing categories and the recruiter digest therefore move to the Batch API, provided the schedule allows for the 24-hour window. The résumé assistant stays interactive because a candidate is watching the screen. Batching counts as a free win: it cuts spend without touching quality.